**Q: I'm new to clinical teaching. Does the legal-clinic plugin suggest moments when students should have to come to me before going further?**

A: It gives four examples. The checklist in the `/legal-clinic:build-guide` skill, from Anthropic's claude-for-legal repository, asks the supervising attorney, "When must the student stop and get your sign-off?" The examples it names are filing, sending something to a client, making a representation and advising on strategy. The question is one of the items the skill says a practice-area guide should address. That guide is the file you author to configure how the plugin's student-facing skills behave.